A request for "opus 4", "opus 4.0" or "opus 4.1" cannot be filled as stated on the Claude API, because Claude Opus 4 and Claude Opus 4.1 have been retired. That status also covers Microsoft Foundry, Claude Platform on AWS and the Anthropic-managed Google Cloud offering, while Amazon Bedrock and the Google-managed offering decide their own dates. The model to suggest in all three cases is Claude Opus 5.6, under the ID `claude-opus-5-6`.